Lawvable supplies two of the default watched registries in the Legal Builder Hub plugin, the community legal skills installer in Anthropic's claude-for-legal GitHub repository. The first, awesome-legal-skills, is a curated list of AI agent skills for legal work, located at `github.com/lawvable/awesome-legal-skills`. The second, agent-skills, is a curated collection of agent skills for legal work, located at `github.com/lawvable/agent-skills`.